Two statements are required whenever fixtures or dies appear on a quote: whether their cost is amortized or billed on its own, and who ends up owning them. The first matters because the choice alters the comparison completely, and a separate charge as non-recurring engineering (NRE) is common. Anthropic's Claude for Manufacturing plugin attaches both requirements to the tooling line of its `quote-build` skill.